**Briefing: performance advice for Zoom Layers API immersive mode**

*Subject.* Immersive mode lets a Zoom app take over the entire meeting video area and place participant feeds, images and web content on it. The Zoom plugin, a partner-built Claude plugin in the anthropics/knowledge-work-plugins repository, gives five performance tips for apps that use this mode of the Zoom Apps SDK Layers API.

*Animation.* When a layout animates, the plugin recommends using `requestAnimationFrame`.

*Images.* The `drawImage` method adds backgrounds, overlays and borders. Two tips concern it. The first is to minimize the number of `drawImage` calls by batching updates. The second is to pre-render complex backgrounds to a canvas.

*Stacking.* Each drawn element has a `zIndex`, its stacking order, where a higher number sits on top. The advice is to keep these values low, in the 0-10 range. The plugin's own snippets stay inside that range, with a background at 0, participants at 1 and a webview overlay at 2.

*Cleanup.* Elements that are no longer in use should be cleared to free resources. The example shows a clearing method for each kind of element:

```javascript
await zoomSdk.clearParticipant({ participantUUID: 'uuid' });
await zoomSdk.clearImage({ imageId: 'id-from-drawImage-response' });
await zoomSdk.clearWebView();
```

*Further material.* The plugin's immersive-mode example directs developers to the Layers docs at https://developers.zoom.us/docs/zoom-apps/guides/layers-api/ and to a sample app, `zoom/zoomapps-customlayout-js`, hosted on GitHub at https://github.com/zoom/zoomapps-customlayout-js.